Omar wrote a script that generates the code for his Claude Code extension from a large decision table, producing blocks inside blocks inside blocks. Once the table grew, the extension stopped loading.

The extension is a mod, and its code is the hooks module. A file in a hooks module can't nest scopes, such as functions, blocks and loops, more than 2,000 deep. Past that limit, Claude Code writes a line with the mod's name, `hooks module did not load:`, the file, and `code nested too deep to scan: more than 2000 scopes`.

Omar has to rewrite the code so its scopes nest less deeply, which in his case means changing the generator. He can check without starting a session, because this command reports the same reason:

```bash
claude plugin validate ./first-mod
```